Deciding whether maintenance money goes to a rebuild, a replacement, an overhaul of preventive maintenance (PM), or a spare part nobody stocks today depends on knowing which assets cause the most downtime. The breakdown-diagnosis skill in the Claude for Manufacturing plugin says maintenance managers make these spending decisions from a ranked list of those assets. The skill's name for the asset responsible for the most downtime is the "bad actor."